**Hiding a skill's description from Claude Code's context**

Suppose you always trigger a certain Claude Code skill yourself and don't want its description occupying the context window from the beginning of each session. The control to use depends on who wrote the skill. If someone else wrote it, hold the description back from settings with `skillOverrides`. For a manually invoked skill of your own, set `disable-model-invocation: true` for that skill. Both routes leave the description out of context until the skill is needed.